Fresh from a Java job, a developer is helping a surf school add beginner tips to its PHP lesson calendar. Habit makes her type `messages()` with parentheses and look for a builder. The Anthropic PHP SDK has a different shape: `messages` is a property of the client, so the call chain is `$client->messages->create(...)`, and the values go in as named arguments.

```php
<?php
require 'vendor/autoload.php';

use Anthropic\Client;
use Anthropic\Messages\Model;

$client = new Client();

$message = $client->messages->create(
    model: Model::CLAUDE_OPUS_5_6,
    maxTokens: 1000,
    messages: [
        ['role' => 'user', 'content' => 'Give three tips for a first surf lesson.'],
    ],
);
```

Three names matter here. `model:` takes the constant `Model::CLAUDE_OPUS_5_6`, `maxTokens:` is written in camel case and set to `1000`, and `messages:` is an array of entries with the keys `'role'` and `'content'`.